**`crossSessionInbound` and `dialogExpiry` settings**

`crossSessionInbound` and `dialogExpiry` are two Claude Code settings added in version 2.1.224 on August 7, 2026. They came with a delivery rule for cross-session messages, meaning messages that one Claude Code session sends to another. When the receiving session is running with bypassed permissions, the message is held until you approve it. Messages addressed to any other session are delivered automatically.